`BetaOrganizationTunnelCertificate` is the object returned by Archive Tunnel Certificate, the beta Claude Admin API endpoint that archives an MCP tunnel's certificate. The endpoint is deprecated in favor of `/v1/tunnels` on the Claude API. An example 200 response contains seven fields, with `type` set to `"tunnel_certificate"`:

```json
{
  "id": "tcrt_01JmWq4ZxnBvR7tKpY2sLdH9",
  "archived_at": "2024-11-01T23:59:27.427722Z",
  "created_at": "2024-10-30T23:58:27.427722Z",
  "expires_at": "2024-10-30T23:58:27.427722Z",
  "fingerprint": "9f86d081884c7d659a2feaa0c55ad015a3bf4f1b2b0b822cd15d6c15b0f00a08",
  "tunnel_id": "tnl_01Hx9Kp2RtQvMn3sWbYdLcF8",
  "type": "tunnel_certificate"
}
```